The `pg_stat_activity` listing is what to check when a database is in use during the swap in a Kubernetes restore of self-hosted Claude Managed Agents. The swap runs these two statements:

```sql
ALTER DATABASE <database> RENAME TO <database>_upgraded;
ALTER DATABASE <database>_restored RENAME TO <database>;
```

Either one can fail while connections to the database remain open. Close the connections that `pg_stat_activity` shows, a connection pooler's among them, and then run again each statement that didn't succeed.